Two account executives on Dana's sales team both say they use AI daily, but she cannot tell what kind of use is worth encouraging. One pastes in questions and retypes the answers elsewhere. Dana wants a standard to aim for.

According to Anthropic's Claude Cowork deployment guide, "Deploying Claude across your organization," the employees seeing real results are those who embed AI into how work actually gets done. The guide makes that concrete. It means AI that reads the same spreadsheets analysts read, drafts against the same templates the legal team uses, and updates the same CRM, the customer records system, that sales reps live in. It also means AI that hands back finished work rather than suggestions.

Dana can turn this into two questions for each rep: does the AI work in the team's actual files and systems, and does it return something finished?